Claude Duet signs in to websites on a user's behalf, and Anthropic says an agent doing that changes phishing in two ways. First, the sign-in form, where the user types a password inside the Claude app, is designed to keep that password from the model, which makes it harder for a hidden instruction to extract it. Second, the form is itself a target, because anything that asks for a password can be imitated.